The Claude Agent SDK has feature parity with Claude Code, according to the Claude Cookbook tutorial "The chief of staff agent" (September 12, 2025). With it, a developer can use all of Claude Code's capabilities in a programmatic, headless manner. The tutorial's prose refers to the library as the Claude Code SDK, while its Python examples import from the `claude_agent_sdk` package, so both names there point to the same SDK.